**How soon a removed Cowork task is gone**

Two timelines apply when you get rid of a Claude Cowork task. Your task history stops showing it right away, while Anthropic's backend storage systems delete it within 30 days, in line with the company's data retention periods. You can do this whenever you choose, either by selecting tasks in the Tasks list and clicking the trash icon, or by clicking the "⋮" beside a task and using "Delete".